The Claude Managed Agents client for Amazon Bedrock (beta) is a separate SDK client from the one used for Claude in Amazon Bedrock (`bedrock-mantle`), yet it ships in the same packages. Getting it means installing the latest SDK version with the Claude in Amazon Bedrock install commands, or upgrading an existing install through your package manager. Model IDs do not carry across: those for `bedrock-mantle` don't work with Claude Managed Agents, whose agents take an inference profile ID such as `us.anthropic.claude-sonnet-5-5` in a US region.